**Q: Hi all! I want to chart our organization's usage and cost over time. Is there a call in the TypeScript SDK that comes back grouped into time periods?**

Yes, the Anthropic TypeScript SDK has two reports whose results are time buckets, both in the beta organization analytics resource.

```ts
const usageOverTime = await client.beta.organization.analytics.usageReport.list({ ...params });
const costOverTime = await client.beta.organization.analytics.costReport.list({ ...params });
```

`usageReport.list` requests GET /v1/organizations/analytics/usage_report and returns `BetaAnalyticsUsageReportTimeBucketsReportPageCursor`. `costReport.list` requests GET /v1/organizations/analytics/cost_report and returns `BetaAnalyticsCostReportTimeBucketsReportPageCursor`. The SDK properties are camelCase, while the HTTP paths use underscores (`usage_report`, `cost_report`), which matters if you compare SDK calls with raw requests.